Google Cloud (Anthropic managed) exposes Retrieve a Telemetry Destination through `claude.googleapis.com`. The usual path `/v1/organizations/telemetry_destinations/$DESTINATION_ID` is appended to a prefix that names the project, the `global` location, and `claudeOrganization/invoke`. The bearer token comes from a `gcloud` command. The call reads one OpenTelemetry destination's configuration, state, and most recent delivery results.

```bash
curl https://claude.googleapis.com/v1/projects/$ANTHROPIC_GOOGLE_CLOUD_PROJECT/locations/global/claudeOrganization/invoke/v1/organizations/telemetry_destinations/$DESTINATION_ID \
    -H 'anthropic-version: 2026-10-21' \
    -H "Authorization: Bearer $(gcloud auth application-default print-access-token)"
```